**Can Claude Sonnet 5 look at screenshots of my dashboard and draw an improved mockup back?**

It can do the first half. Claude Sonnet 5 accepts text and images as input, so screenshots are valid input. Its output is text only, which means you would get a written critique or description and not a picture.

Two size limits apply. The context window is 1M tokens. The maximum output is 128K tokens on the synchronous Messages API. These are separate numbers, so a 1M-token window does not let Claude Sonnet 5 write a 1M-token reply: a synchronous response is limited to 128K tokens.